Claude Desktop on 3P with Amazon Bedrock can run `aws sso login` on a user's behalf, opening the browser after an in-app prompt. It does so at first launch when the AWS SSO cache isn't fresh, and again each time the IAM Identity Center session expires. A fresh cache leads to the welcome screen instead. Users see this pattern under the named profile approach, configured with `inferenceBedrockProfile`.